**Q: Unredeemed Claude gift. Does it go bad?**

Yes. A previously purchased Claude gift subscription expires 365 days after the purchase date. The count starts on the day the gift was bought, not on the day you opened the email or were handed the link. If you aren't sure how much time is left, ask the person who gave it to you when they made the purchase. To use the gift before it expires, redeem it on the web at claude.ai/gift/redeem. One timing issue to watch: if you have an active iOS or Android subscription, you need to wait until that mobile subscription ends before you can redeem.